Why might a longer prompt to a Claude model perform worse than a carefully chosen one, even though both fit? A bigger context window (the model's working memory for a response) does allow lengthier and more complex prompts, yet available space is only half of the question. Curating the contents is equally important, because accuracy and recall fall off as the token count grows. This decline is known as context rot.